**Q: I've set up filtering proxies before, and the weak spot is usually a process that simply connects directly. What forces traffic through the proxies in Anthropic Sandbox Runtime on Linux and macOS?**

Each platform closes off direct routes in its own way. On Linux, Anthropic Sandbox Runtime (`srt`) removes the sandboxed process's network namespace entirely. All network traffic must then go through the proxies running on the host, which listen on Unix domain sockets that are bind-mounted into the sandbox. On macOS, the Seatbelt profile used with `sandbox-exec` allows communication only to a specific localhost port. The proxies listen on that port, creating a controlled channel for all network access.